Pairing an Airwallex invoice with its ledger entry starts with `metadata`, which holds the ledger invoice number when the invoice was created with one. Failing that, the match combines customer, amount and due date, and the customer's name and email come from running `retrieve_billing_customer` on `billing_customer_id`. Airwallex's own `number`, such as `INV-XXXX-0002`, is no help because nothing in the ledger corresponds to it. This matching order is defined in invoice-chase, a skill in Anthropic's Small Business plugin.